**Detecting leftover data after a Claude Code retention sweep**

Old data can survive Claude Code's retention sweep when listing or deleting files goes wrong, and the `retention_sweep` OpenTelemetry event signals such trouble with a value above zero in `error_count`. A second signal is more ambiguous. It rises above zero when files past the retention period weren't deleted, and also when the sweep came across stale synced skills and plugins folders. That counter is `files_past_cutoff`, and it should be interpreted alongside `error_count`. Convert both string values to numbers before testing them against zero.